# Decision Guide: Choosing Building Blocks for a New MCP Implementation

This guide applies to clients and servers built against revision 2026-07-28 of the Model Context Protocol (MCP) specification.

**Is the feature safe to adopt?**
Check the deprecated features registry first, because it lists every feature currently in the Deprecated state. A listed feature still belongs to the specification, yet its removal is scheduled under the feature lifecycle and deprecation policy. New implementations should not take it on.

**Which HTTP transport?**
Choose Streamable HTTP. The alternative, HTTP+SSE, has been deprecated since protocol version `2025-03-26`, and revision 2026-07-28 formally moved it into the Deprecated state of the lifecycle policy (SEP-2596). Implementations already on HTTP+SSE should migrate.

**How should a client register with an authorization server?**
The answer depends on what the authorization server supports.

- If it supports Client ID Metadata Documents, use them. Revision 2026-07-28 deprecated the OAuth 2.0 Dynamic Client Registration Protocol as a client registration mechanism in their favor.
- If it does not support them, Dynamic Client Registration is still available for backwards compatibility with that server.

**How should a server learn which directories or files to work on?**
Roots was deprecated in revision 2026-07-28, so pick one of the three suggested replacements.

| Replacement for Roots | Where the directory or file is given |
|---|---|
| Tool parameters | As an argument of the tool call |
| Resource URIs | In the URI of a resource |
| Server configuration | In the server's own settings |